The Productboard connector for Claude supports questions about a team's product data. Its Claude marketplace listing says: "Ask a question in plain language, and Claude answers from your own product data." That data lives in Productboard, a product management platform for customer feedback, features, initiatives and specs, and Claude sees only what the asking user can see there.